Month-end closing in a bookkeeping product is handled by an agent that matches bank lines to receipts over many steps. To keep accountants from staring at a silent screen, the developer long ago put this rule in the prompt:

```text
After every 3 tool calls, summarize progress
```

Now that the agent runs on Claude Opus 4.8, the rule is worth testing for removal. Claude Opus 4.8 gives the user more regular and higher-quality updates throughout long agentic traces, meaning extended runs of reasoning and tool calls, so scaffolding that forces interim status messages may no longer be needed. The developer can delete the line, run a typical closing and read what the model reports. Should those updates be the wrong length or cover the wrong things for accountants, the fix is to describe the desired updates in the prompt and supply examples.